Every time an analysis finishes on the remote Linux server, a geophysicist opens a separate file transfer program to drag results back to his laptop. Some of the seismic volumes are large.

If the server is connected to Claude Science over SSH, Claude can handle these transfers itself, provided the Claude desktop app is version 19.9903 or later. With that version, Claude can:

* export an analysis
* copy files between the connected machine and the chat
* copy large files from the machine to a folder he has added from his computer

For a small figure, he asks Claude to copy it into the chat. For the large volumes, he adds a folder from his laptop and asks Claude to copy the files there. As with any SSH connection in Claude Science, his computer has to stay awake with the desktop app open while Claude works.